The IT generalist at a brewery-supply wholesaler is ready to create a user and send its credentials so that Anthropic can write to the company's own bucket. With a customer-held Amazon S3 bucket for Enterprise Frontier Safeguards (EFS), access is arranged another way.

The CloudFormation stack creates IAM roles in the wholesaler's account, such as `anthropic-efs-${RoleDigest}-ingest`, where `RoleDigest` is a 20-character value that makes the stack's role names its own. Anthropic's broker roles in AWS account `804820989669` assume those roles:

```yaml
Principal: {"AWS": "arn:aws:iam::804820989669:root"}
Action: sts:AssumeRole
```

Conditions narrow that principal. The caller's ARN must match `arn:aws:iam::804820989669:role/anthropic-storage-broker-*`, and `aws:PrincipalOrgID` must be Anthropic's AWS organization. The call must also carry the stack's external ID (`sts:ExternalId`) and a source identity (`sts:SourceIdentity`) that the role accepts, for example `anthropic-efs-ingest` on the ingest role.